**A very noisy background command ended on its own in Claude Code**

When a background command in Claude Code prints an enormous amount of output and then disappears without you stopping it, look at stderr. Claude Code puts a note there giving the reason when it ends a task for producing too much. The threshold is 5GB: a background task whose output goes past that size is terminated automatically by Claude Code's output limit for background tasks.